**Reloading plugins and reading files in a TypeScript Agent SDK session**

Plugins, skills and output styles each have a reload call on the `Query` object that the TypeScript Agent SDK's `query()` returns: `reloadPlugins(options?)`, `reloadSkills()` and `reloadOutputStyles()`. Only the first takes options, the boolean `holdOnCacheImpact` and the `SdkPluginConfig[]` array `addPlugins`. Reading a file as `'utf-8'` or `'base64'`, optionally with `maxBytes`, uses `readFile(path, options?)`, whose result may be `null`. A path and a numeric `mtime` are the arguments of `seedReadState(path, mtime)`.

```typescript
// q: Query
await q.reloadSkills();
const file = await q.readFile("README.md", { encoding: "utf-8" });
if (file === null) console.log("no result");
```